**Rewrite cost per model when moving to the 1-hour cache**

The first 1-hour request that adds a turn to a conversation cached at 5 minutes rewrites the whole prompt. Anthropic priced it on October 21, 2026, at list prices, with just over 100,000 tokens and `max_tokens` at 16:

| Model | First 1-hour request | Turn reading the cache |
| --- | --- | --- |
| Claude Fable 5.1 | $2.01 USD | $0.026 USD |
| Claude Opus 5.5 | $0.80 USD | $0.020 USD |
| Claude Sonnet 5.5 | $0.40 USD | $0.010 USD |
| Claude Haiku 5.5 | $0.10 USD | $0.005 USD |

Claude Haiku 5.5 was billed at its long context prices.